**Can the Bloodwork plugin in Claude answer general questions about lab tests, such as what goes into a panel, or does it only read personal reports?**

General lookups are handled by a separate skill in the Bloodwork plugin, named `bloodwork-reference`. It looks up blood tests in the Bloodwork reference and covers four kinds of information: what a marker (an individual item on a blood test) measures, the published reference ranges for that marker, the tests in a panel, and the tests followed for a condition. A question about which tests make up a panel falls under this skill. Reading a person's own reports is the job of the plugin's other skill, `bloodwork-own-results`.